**Q: New here. What's this `/claude-api` thing people type into Claude Code, and can it help me move a repo to a newer model?**

It's a Claude Code command, and it can migrate a project's code to a newer Claude model. Type the command followed by a plain-language description of the move you want:

```text
/claude-api migrate this project to the latest Claude Opus model
```

If the project calls Claude in Amazon Bedrock (the Messages API on the `bedrock-mantle` endpoint), remember that model IDs there carry an `anthropic.` prefix, as in `anthropic.claude-opus-5-5` for Claude Opus 5.5. That model isn't listed as open access, so check its criteria in the AWS console. Claude Code should be on its latest version when used with Bedrock, and `claude update` upgrades it.